When a security setting gets a new sign-off, the on-call tool at a drone photography company shows a blank "owner" column, so the analyst asks around the office to find out who did it and at what time.

The Compliance API Activity Feed on Claude Platform supplies both details. Take a Security posture activity (`org_security_control_attestation_updated`) whose `action` is `attested` and whose `actor` has the type `user_actor`. That actor is the person who made the attestation, the recorded statement about a security control, and `created_at` is the moment they attested.

```json
{
  "created_at": "2026-10-20T15:04:00.220114Z",
  "actor": {
    "type": "user_actor",
    "email_address": "priya@example.com",
    "user_id": "user_01WxYzAbCdEfGhJkMnPqRsTu",
    "ip_address": "192.0.2.34",
    "user_agent": "Mozilla/5.0..."
  },
  "action": "attested"
}
```

The tool can check `actor.type` first, then fill the owner column from `email_address` or `user_id`. It can keep `ip_address` and `user_agent` as extra context.